When engineering teams focus on shipping features, work such as test optimization, build fixes and pipeline improvements accumulates in their backlogs. In CircleCI's view, AI tools are making this worse, because they produce code faster than teams can maintain it. CircleCI therefore set out to create an autonomous agent able to take on routine maintenance and check its own fixes before any human looks at them. The agent it built with Claude for this purpose is Chunk.